The version string `code_execution_20260120` marks a minimum on the Claude API. A request must include the code execution tool at that tool version or a later one before Claude can call your tools from the code it writes and runs. The feature with this requirement is programmatic tool calling. A Python `tools` list that begins like this meets the version condition:

```python
tools=[
    {"type": "code_execution_20260120", "name": "code_execution"},
    # your own tool definitions follow
]
```